Ben builds his EKS node group from his own launch template and has been typing firewall rules by hand after each machine comes up, to keep agent pods away from services on the host.

For Claude Managed Agents sandbox nodes whose boot you control, including your own Kubernetes, the rules must run at every boot before the kubelet starts. A systemd unit installed by user data works. Making the kubelet's start depend on it means a node without the rules runs no sandbox.

```sh
for tables in iptables ip6tables; do
  $tables -w -t mangle -I PREROUTING 1 -i eni+ -m addrtype --dst-type LOCAL -m conntrack --ctstate NEW -j DROP
  $tables -w -I INPUT 1 -i eni+ -m conntrack --ctstate NEW -j DROP
done
```

`eni+` matches pod interfaces under the AWS VPC CNI; `ip link` shows another plugin's prefix. Ben keeps the IPv6 pair on his IPv4 cluster, because pod interfaces have link-local IPv6 addresses. NodeLocal DNSCache and IPVS-mode kube-proxy need accept exceptions.